**Q: My understanding is that the Intapp Celeste connector for Claude is read-only, so I can look records up but can't change anything. Is that right?**

No, the connector goes beyond lookups. Its Claude Marketplace listing names three actions: users can search, create and update records across the Intapp Celeste portfolio from Claude. Writing is therefore part of its stated scope, alongside reading. The tool list matches this, since it includes dc_create_record and dc_update_record as well as dc_find_records. On the retrieval side, the listing says these actions come "with secure, compliant retrieval via Intapp Celeste connector with Claude." That wording is how the listing itself characterizes the retrieval.